**`Close`, `close()` and enumerator disposal for thread streams**

`Close` in Go, and `close()` in Java, PHP and Ruby, end a stream from the Claude SDK's message thread helper before it has been fully read. C# uses a different mechanism: disposing of the enumerator, which happens when code exits an `await foreach` loop. Each of these frees the thread so that the next turn can go ahead. They are for early exits only, since reading through to `message_stop` is how the helper records a response. Message threads are in beta and use the `message-threads-2026-08-12` header.